**"Parallel tool calls" made me expect the page fetch to be done by the time I'm asked to run my shell command. Isn't it?**

Not when the group mixes the two kinds of tool. Suppose Claude requests `web_fetch`, a server tool that Anthropic runs, alongside a user-defined client tool named `run_command`. The Claude API does not run the fetch at that point. It returns immediately with `stop_reason: "tool_use"` so that your client tool goes first.

The response contains a `server_tool_use` block for `web_fetch` and a `tool_use` block for `run_command`, with no fetch result. You run the command and send a user message holding only its `tool_result`. That next request is what makes the API run the deferred `web_fetch` and let Claude continue.